The marketing team tells a privacy program manager it wants to personalize ads using behavioral data. She needs a quick read on whether it can go ahead, needs a formal assessment first, or should not happen at all.

Claude for Legal's `privacy-legal` plugin triages a new feature or processing activity with one command:

```
/privacy-legal:use-case-triage "Marketing wants to use behavioral data for ad personalization"
```

The result is one of four classifications: PROCEED, PIA REQUIRED, DPIA MANDATORY or STOP, where a PIA is a privacy impact assessment and a DPIA is a data protection impact assessment. The skill includes a policy conflict check and handoffs. Its output comes with a conditions table, a lawful basis question and an offer to start the PIA in the same conversation. The classification is a draft for attorney review.